An infrastructure engineer had been in one Claude Code session for an hour and lost count of what was still going on behind the conversation. One job now looked pointless and she wanted it halted, and she also wondered whether an earlier helper had ever completed.

The `/tasks` command answers both questions. Typed inside the session, it lists each item running in the background of that current session:

```text
/tasks
```

From the list she can check on an item, attach to it, or stop it, so the unwanted job can be ended there. The list also includes subagents that have finished. Subagents are the delegated workers that do side tasks in their own context, and because completed ones still appear, an entry in `/tasks` is not necessarily still running. That is where she looks for the earlier helper.